The Updated Financial Estimates table closes page 1 of the earnings-analysis skill's report template in Anthropic's anthropics/financial-services repository. For one fiscal year it shows the old estimate, new estimate and change, and for the following year the new estimate. Its seven rows are revenue, revenue growth, gross margin, EBITDA (earnings before interest, taxes, depreciation and amortization), EBITDA margin, adjusted EPS (earnings per share) and P/E (price-to-earnings ratio). Changes in growth rate and margins appear in basis points. A note dates the old estimates to the prior report.